# Sending Claude Code hook events to external systems

A Claude Code hook of the command type is a script that runs at an event such as PreToolUse and reads JSON describing that event. The plugin-dev plugin in Anthropic's `anthropics/claude-plugins-official` repository includes a hook-development skill, and that skill's advanced reference (`references/advanced.md`) shows three ways to connect such scripts to outside systems: Slack notifications, database logging and metrics collection. The same file also gives three security patterns, namely rate limiting, audit logging and secret detection.

All three integration scripts start by capturing their input with `input=$(cat)`. The Slack example then pulls out the tool name with `jq -r`, posts a message to a webhook, and denies the operation:

```bash
tool_name=$(echo "$input" | jq -r '.tool_name')
decision="blocked"

curl -X POST "$SLACK_WEBHOOK" \
  -H 'Content-Type: application/json' \
  -d "{\"text\": \"Hook ${decision} ${tool_name} operation\"}" \
  2>/dev/null

echo '{"decision": "deny"}' >&2
exit 2
```

Database logging keeps the whole input instead of one field. It inserts the event name `PreToolUse` and the raw JSON into a `hook_logs` table, throws away error output, and exits 0:

```bash
psql "$DATABASE_URL" -c "INSERT INTO hook_logs (event, data) VALUES ('PreToolUse', '$input')" \
  2>/dev/null
exit 0
```

Metrics collection sends the least data: one counter per tool name, delivered to a monitoring system with `nc`.

```bash
echo "hook.pretooluse.${tool_name}:1|c" | nc -u -w1 statsd.local 8125
exit 0
```

Of the three, only the Slack script blocks anything. The database and metrics scripts record the event and finish with exit code 0.